**Q: Since our admin rolled out Claude Code's HIPAA settings example, `/ide` does nothing in my terminal and I've lost diffs in VS Code. What happened?**

The example denies the built-in IDE server. Its `deniedMcpServers` key names the built-in browser, computer use and IDE servers, which the MCP allowlist (`allowedMcpServers`) never evaluates.

Denying `ide` stops Claude Code (local mode) terminal sessions from connecting to VS Code or a JetBrains IDE. As a result, `/ide`, IDE diff views, selection context and diagnostics stop working. The example's README in anthropics/claude-code lists this among the things developers lose, so what you're seeing is expected.